**Q: I keep tweaking our `REVIEW.md` and have no idea whether the edits make Claude Code's reviews better. Is there a way to measure that?**

Claude Code 2.1.347 added a command for this, `/eval-builder`. It tests `/code-review`, Claude Code's review command, on your own past pull requests, which lets you see whether a change to `REVIEW.md` helps.

```
/eval-builder
```

Two conditions came with the release: the command was a beta, and it was offered on paid Claude plans. The material for the test is your pull request history, so you can check an edited `REVIEW.md` against work that your team has already submitted.